**Q: There's no Verify button in my Claude Enterprise CMEK setup, so I assume Anthropic skips checking the key there?**

The check still happens under a different label. When you set up customer-managed encryption keys (CMEK), Anthropic checks the key as you click **Verify**, and on Claude Enterprise that button is **Add**.

A key that doesn't carry your Anthropic organization ID fails the check. Put the ID on the key beforehand, in a key policy condition, a label, or a tag, depending on your key management service. Claude Platform on AWS is the exception to the ID rule: its key policy names your AWS account rather than the organization ID.